# Timeline: one organization's year as Compliance API activities

This fictional history shows which activity types `GET /v1/compliance/activities` would list for common administrative events. Each name works as an `activity_types[]` filter value.

**January.** The company creates a Team subscription, logged as `subscription_started`, a type that also covers new Enterprise subscriptions. Buying seat tiers adds `seat_tiers_purchased`.

**February.** The company's Slack workspace is connected for Claude in Slack, which yields `slack_workspace_claimed`. An Enterprise Grid organization would produce the same type. An org admin also changes a plugin's installation preference, logged as `plugin_installation_preference_updated`.

**April.** The organization applies to a verification program (`verification_program_application_created`), submits evidence (`verification_evidence_submitted`) and has an account linked in the Verification Portal (`verification_portal_account_linked`). When that account is unlinked, `verification_portal_account_unlinked` follows.

**June.** The plan moves from Team to Enterprise as `subscription_upgraded`, and a new contracted seat quantity appears as `subscription_quantity_updated`.

**August.** A user profile is attached to a workspace. The feed shows `platform_workspace_user_profile_attached`, and inference requests served by the workspace must now name that profile.

**September.** A session share goes through its full life: `session_share_created`, then `session_share_accessed`, then `session_share_revoked`.

**November.** Scheduled seat tier downgrades are cancelled (`seat_tier_changes_cancelled`). A cancellation of the subscription is scheduled for the end of the billing period (`subscription_cancellation_scheduled`) and then reversed (`subscription_resumed`).

**December.** The Slack workspace is disconnected, recorded as `slack_workspace_claim_revoked`, and the subscription's renewal is logged as `subscription_renewed`.